**A slow MCP tool call in my TypeScript Agent SDK app returned what looks like a stub instead of real data. Was the output lost?**

The output isn't lost. When Claude Code moves a long MCP (Model Context Protocol) tool call to the background, the `tool_result` block for that call contains just a placeholder. The call's real result arrives in an `SDKTaskNotificationMessage`, which has `type: "system"` and `subtype: "task_notification"`.

Use `tool_use_id` to connect the notification with the original call:

```typescript
if (
  message.type === "system" &&
  message.subtype === "task_notification" &&
  message.tool_use_id === pendingCallId
) {
  console.log(message.status, message.summary);
}
```

Here `pendingCallId` is your own variable holding the ID of the call you're waiting on.